**I still warn my team that Claude invents function behavior whenever it's asked about a repository. Is that warning out of date?**

It overstates things for Claude's latest models, which are less prone to hallucination and give more accurate answers grounded in the code. Less prone does not mean immune, so Anthropic's guidance for current models (including Claude 4.6 and later and Claude Haiku 4.5) offers a sample prompt, wrapped in `<investigate_before_answering>` tags, that reduces hallucinations in agentic coding further. Its closing rule is:

```text
Never make any claims about code before investigating unless you are certain of the correct answer - give grounded and hallucination-free answers.
```

The rule carries one exception: Claude may answer without investigating when it is certain of the correct answer. In every other case it is told to examine the code first.